Looking through the history of a stored onboarding document, a people-operations engineer named Fatima sees several saved versions and no label telling her which one is current.

No such label exists. Memory versions do not carry a flag that marks the latest one. The `anthropic_beta_memory` data source in the Anthropic Terraform provider (public beta) gives her another route: its read-only `memory_version_id` attribute is the ID (`memver_...`) of the memory version that holds the memory's current content. A memory here is a text document at a path inside a memory store. Fatima reads the memory, takes `memory_version_id`, and compares each version's ID with it; the version whose ID matches holds the current content.

```hcl
data "anthropic_beta_memory" "onboarding" {
  memory_store_id = "memstore_..."
  memory_id       = "mem_..."
}
```